Now that models can read far more at once, a developer wonders whether splitting work into pieces and passing notes between steps is still worth the effort. LG CNS thinks it is. Its file-mediated approach with Claude Code began as a workaround: before the 1M-token context window and memory features arrived, preventing quality degradation as context accumulated was the team's hardest engineering problem. LG CNS designed persistent file-based memory and multi-agent coordination through file handoffs to solve it, patterns that Anthropic's case study says anticipated capabilities Anthropic later shipped natively. The team still treats decomposition and context chaining (storing each stage's output as files for the next stage) as core strategy. The reason given is that at enterprise scale, maintaining context taxonomy and output consistency matters more than raw context length.